`API_TIMEOUT_MS`, Claude Code's request timeout, determines how long the retry waits after a streaming request received no response headers. The retry waits one second less than that value, just under 10 minutes by default, so it can outlast a proxy or gateway that holds the response until generation completes. If `API_TIMEOUT_MS` is `0`, the retry waits 10 minutes plus one second per 32KB, or as long as the first attempt when that is longer. Amazon Bedrock is the exception to both rules: there the retry reuses the first attempt's deadline, and the `No response from API` message shows one duration.